A developer building microsites for music festivals wants a brief guard against stock fonts, purple gradients and template layouts. Her model is Claude Opus 4.8, and she already has it propose visual directions before building.

A compact snippet wrapped in `<frontend_aesthetics>` tags works well on Claude Opus 4.8 together with the techniques for design variety, which are proposing options first or specifying a concrete design:

```text
<frontend_aesthetics>
NEVER use generic AI-generated aesthetics like overused font families (Inter, Roboto, Arial, system fonts), cliched color schemes (particularly purple gradients on white or dark backgrounds), predictable layouts and component patterns, and cookie-cutter design that lacks context-specific character. Use unique fonts, cohesive colors and themes, and animations for effects and micro-interactions.
</frontend_aesthetics>
```

Its first sentence lists what to avoid. The second names what to use: unique fonts, cohesive colors and themes, and animation for effects and micro-interactions.